**Exploring code with Claude Code**

Sometimes a developer has no particular bug in mind and simply wants to see what Claude Code suggests about a piece of code. Exploration like this does not require a detailed request. The price is a little extra steering along the way, since more corrections will be needed than with a precise instruction. Anyone willing to accept that cost can use a vague prompt, such as:

```text
what would you improve in this file?
```